Fixing grammar, extracting data, and summarizing an email thread count as short, simple tasks, and they went to Claude Haiku 5.5. Finance and accounting tasks, document drafting, and record updates across connected apps count as everyday work, and they went to Claude Sonnet 5.5. These were the assignments made at launch, on December 14, 2026, by the Claude Enterprise model router known as Auto. According to Anthropic, the pairings are not fixed and may shift later, including when new models arrive.